A `page_location` citation ties a claim in a Claude API response to pages of a PDF document. Its fields are `cited_text`, `document_index`, `document_title`, `start_page_number`, and `end_page_number`. The start is 1-indexed and the end is exclusive, which is why a passage on page 1 appears as start 1 and end 2. The `cited_text` field, which holds the exact passage, is not counted toward output tokens.

```json
{
  "type": "page_location",
  "cited_text": "The exact text being cited",
  "document_index": 0,
  "document_title": "Document Title",
  "start_page_number": 1,
  "end_page_number": 2
}
```